**Three beta security tasks for Claude Code**

Sorting through findings that other scanners already produced, analyzing the attack surface of a repository, and reviewing pull requests inside GitHub Actions are the three tasks that Anthropic announced in beta on Nov 24, 2026. All three belong to one tool, the Claude Security plugin, which is a plugin for Claude Code. Anthropic published the announcement in its changelog on claude.com.